**A household of mine has no investment policy statement. What does the drift analysis in Claude for Financial Advisors say about that?**

It says so in the "Reference on file" flag. In the Flags section of the portfolio-rebalance-review drift-analysis template, from Anthropic's Claude for Financial Advisors plugin, that line takes one of two forms:

```
[IPS last reviewed [date] against the firm's cadence | no IPS or stated risk tolerance on file — figures above are against [the reference] only]
```

When an IPS (investment policy statement) exists, the flag gives the date it was last reviewed against the firm's cadence. Where there is no IPS or stated risk tolerance on file, the flag states that and notes the figures are measured against the named reference only.